Dana, a security analyst, is about to build a spreadsheet for tracking what the company's Slack assistant does in BigQuery and GitHub, assuming her existing monitoring can't see it.

She can skip the spreadsheet. The assistant is Claude Tag, Claude working in Slack channels, and it acts through service accounts: its own accounts in each tool, provisioned by the organization. What Claude Tag does through a connection therefore shows up in that tool's own audit log the same way any user's actions do, under an account her security team already watches. Dana opens the tool's audit log and looks for Claude Tag's service account.

Not every action appears there under that account. Work done with a member's personal connectors is recorded under that member's name instead, so she looks for those actions under the person who made the request.